To turn off the skills and workflows bundled with Claude Desktop, an administrator sets one true-or-false value in the managed configuration. With JSON, whether kept as a local file or served as bootstrap remote configuration, it goes in the `workspace` object:

```json
{
  "workspace": {
    "disableBundledSkills": true
  }
}
```

An organization that deploys settings by plist or registry uses the MDM key `disableBundledSkills`, without the `workspace` wrapper. The option first appeared in the release dated 2026-06-25, Claude Desktop v1.15962.0.